Meko includes a hosted knowledge base, a store of documents that users upload to the platform. On its Claude marketplace listing, Meko says uploading is easy and that it spares users from writing complex data pre-processing pipelines. Knowledge base documents are one of the three kinds of shared context that Meko keeps, alongside agent memory and conversations.